The citations feature, which returns the passages that support Claude's claims about a document, is available on both variants of Claude Models on Google Cloud. One variant is Claude Models on Google Cloud (Anthropic managed), and the other is Claude Models on Google Cloud (Google managed). Both offer citations through the Messages API with all models.